A code-review bot for a robotics firm runs on Claude Platform on AWS. Pull requests sometimes sit without comments because the model declined, and the engineer wants a second model to step in. She needs to check which models allow this before choosing one for the bot.

The fitting feature is client-side fallback, SDK middleware that retries a refused Messages API request on the next model in a list set on the client. On Claude Platform on AWS it is in beta for nine models: Claude Fable 5.2, Fable 5.1, Fable 5, Opus 5.6, Opus 5.5, Opus 5, Sonnet 5.6, Sonnet 5.5, and Haiku 5.5. No Claude Mythos model is among them.

With a supported model chosen, she adds the middleware with her fallback list and calls the SDK's beta Messages method. The response names the model that answered.